A new associate on an equity research team has the earnings release, a spreadsheet of margins and notes on management's outlook. He cannot decide what goes first in the write-up and what can wait for later pages.

The report template in the earnings-analysis skill, part of the earnings-reviewer plugin in Anthropic's anthropics/financial-services repository, sets the order for the first five pages of an earnings update. Page 1 is the Earnings Summary, which holds the header, a summary box, the investment impact bullets and updated estimates. Pages 2-3 are the Detailed Results Analysis, with one page on revenue and one on profitability. Pages 4-5 cover Key Metrics & Guidance, again one page each.

His margin spreadsheet therefore feeds the profitability page within pages 2-3, and his outlook notes feed the guidance page within pages 4-5.